Anjali owns an insurance agency and opens a fresh conversation with one line: "I reconcile commissions, and I'd like to stop doing it by hand." Claude has not seen her do the work, so that sentence is all there is to go on.

When the owner has not walked through the task in the conversation, the `build-agent` skill in Anthropic's Small Business plugin tells Claude to ask for a concrete account of the last time they did it. Real specifics beat an abstract description, the skill says, and it gives the contrast: "last Tuesday I pulled the carrier file, matched it against what we'd booked, and chased six discrepancies" tells more than "I reconcile commissions." For getting a complete picture without an interrogation, the skill directs Claude to read `reference/capture.md`. It ranks this route second; watching the task done in the conversation is much better.